**Why the Claude CLI starts on a model missing from `availableModels`**

An organization on a Claude Enterprise plan may list models under `availableModels` in Claude Code's `managed-settings.json` and then notice the Claude CLI starting on a model that isn't in the list. This happens when the list leaves out the default model chosen in Organization settings > Models: the CLI skips the list and starts on that default. To stop the list from being bypassed this way, set `enforceAvailableModels`.